`httpx2.Response`, `httpx2.Request`, `httpx2.Headers` and `httpx2.URL` are the types of the HTTP objects that `anthropic` Python SDK 1.x returns, replacing the same-named classes from `httpx`. Because the attributes are unchanged, the break is narrow. Only `isinstance` checks and type annotations that name `httpx.Response`, `httpx.Request`, `httpx.Headers` or `httpx.URL` have to be updated.

```python
import httpx2

def is_sdk_response(obj: object) -> bool:
    return isinstance(obj, httpx2.Response)  # was httpx.Response
```